Step-by-step task guides, advice on prompting and project setup, accounts of how Anthropic's own teams work, and a guide to enterprise adoption: Anthropic has published all four kinds of material for Claude Code users. They are, in that order, Common workflows, Best practices, "How Anthropic teams use Claude Code", and the Scaling agentic coding guide. Patterns from these four resources are the basis for the copy-paste prompts gathered in the Claude Code prompt library.